Suppose a team saves Claude Fable 5.2 conversations from one account and replays them through a second, unlinked account. The earlier reasoning doesn't reach the model, because the API discards reasoning blocks that a different account produced. To preserve it, route every stored conversation back through its originating account or a linked one. The rule applies to the `thinking` blocks that Claude Fable 5.2 returns in the Messages API.